Ground-truth label verification is the eval audit step that tests whether the expected answers are correct. Sample ten cases and re-derive their expected answers independently. The step is worth doing even on widely used benchmarks, which routinely carry meaningful label error. Wrong labels put a cap on the accuracy that can be measured, for reasons that have nothing to do with the model.